# How to Connect to Microsoft Foundry from Java and Inspect the First Response

These steps set up the Anthropic Java SDK for Microsoft Foundry and show what comes back over HTTP.

**1. Declare both dependencies.** The Foundry artifact is installed alongside the base `anthropic-java` dependency, at the same version, and does not replace it.

```kotlin
implementation("com.anthropic:anthropic-java:3.27.0")
implementation("com.anthropic:anthropic-java-foundry:3.27.0")
```

**2. Hand the backend to the client.** A `Backend` is the platform-specific implementation that each cloud dependency provides. Create the Foundry one with `FoundryBackend.fromEnv()` or `FoundryBackend.builder()`, then pass it to `.backend()` on the client builder.

```java
AnthropicClient client = AnthropicOkHttpClient.builder()
    .backend(FoundryBackend.fromEnv())
    .build();
```

**3. Switch on logging.** Before launching the application, set the `ANTHROPIC_LOG` environment variable. The value `info` enables logging, and `debug` makes it more verbose.

```bash
export ANTHROPIC_LOG=debug
```

**4. Request the raw response.** Placing `withRawResponse()` before the HTTP method call gives access to the status code, the HTTP headers, and the raw response body. Here `params` is a `MessageCreateParams` object that your application has already built. `HttpResponseFor` and `Headers` are imported from `com.anthropic.core.http`.

```java
HttpResponseFor<Message> message = client.messages().withRawResponse().create(params);

int statusCode = message.statusCode();
Headers headers = message.headers();
```

**5. Recover the typed object.** Asking for the raw response does not cost you the Java class. Calling `parse()` on the `HttpResponseFor` object deserializes the response into a `Message`.

```java
Message parsedMessage = message.parse();
```